Three teams at a media company use different sandbox providers and languages. An architect wants to know which example each team should start from to run agent sessions there.

Anthropic's `claude-quickstarts` repository has webhook-started Claude Managed Agents demos for them in `managed-agents/self-hosted-sandboxes`. In each, a deployed handler verifies Anthropic's `session.status_run_started` webhook, drains the environment's work queue and starts one sandbox per claimed session.

- `daytona/` is a FastAPI app. It starts a Daytona sandbox per session, running the Python SDK worker.
- `modal/` is a Modal app. It starts a Modal Sandbox per session with a per-session Volume at `/workspace`, running the same Python SDK worker.
- `vercel/` is a Vercel Function. It starts a Vercel Sandbox per session, running the TypeScript SDK worker.

Python teams therefore look at `daytona/` or `modal/`, and a TypeScript team looks at `vercel/`.